**A conversation between two engineers about tagging a project**

*Priya has to put `cost_code` = `CC-4410` on a claude.ai project in her company's Claude Enterprise organization, using the project tags beta and the Admin API.*

**Priya:** Where do I start?

**Tomás:** Check two things first. The organization needs access to project tags, and the tag key, meaning the category `cost_code`, has to exist. An organization owner creates it in claude.ai on the tags page, https://claude.ai/admin-settings/tags, under **Organization settings**.

**Priya:** It exists. What's the sequence after that?

**Tomás:** Four steps. Look up the tag key, add your value if the tag key needs it, find the project's ID, and set the tag. Reports then count the project's usage under `CC-4410`.

**Priya:** How do I know whether the second step applies?

**Tomás:** Read `allow_any_value` on the tag key object from the lookup. If it's `false`, the project can take only values on the key's list, so `CC-4410` must be on that list. If it's `true`, any valid value is accepted, apart from archived ones. In claude.ai those settings appear as **Predefined values only** and **Any value**.

**Priya:** The object has both a `key` and an `id`. Which do I send?

**Tomás:** That depends on the step. Adding a value to the list takes the `id`, something like `tkey_011CApj74oBi3YEPAowfXi4W`. Setting or removing the project's tags takes the `key`, which is the name `cost_code`.

**Priya:** So step two uses the ID and step four uses the name.

**Tomás:** Correct.